Business-pulse, a skill in Anthropic's small-business plugin, treats having nothing connected as a supported path. Claude is told not to stop and not to send the owner off to connect tools. It asks once, in one short message, for cash in the bank now and roughly a week ago, anything overdue (invoices owed to the owner and bills the owner owes), sales this week versus a normal week, and anything already worrying them. It then builds the same one-page pulse, labels the source line "owner-supplied, not pulled," and skips any section lacking a number.